**Q: One reply from my agent seemed weaker than usual. How can I confirm which Claude model wrote it in self-hosted Claude Managed Agents?**

Retrieve the session and compare the model ID it shows with the model your agent names. With the `anthropic` inference provider, a fallback model can answer a request that a safety classifier declined, and that model might be less capable than the agent's own. If a fallback model wrote the latest reply, the retrieved session shows the fallback's ID in place of the agent's model.

Two limits apply. The ID reflects the most recent reply, so check while the reply in question is still the latest. Searching the session's events won't help, because no event reports a fallback.